Judging a project's potential impact draws on high-impact exemplars in the field: how they were framed and evaluated, how the new project measures against them, and what the field expects. That search, Literature Integration Point 3, accompanies work that classifies the project type, picks a fitting optimization function, scores both axes, compares with benchmarks, states value system alignment and plans communication for different audiences. About 2-3 days produce a 2-page Impact Assessment Document. This is Phase 4 (Skill 3) of the scientific-problem-selection workflow in Anthropic's Bio-Research plugin.